**Do I need to restart sessions after an MCP server outage?**

*An MCP server on our private network was unreachable for a while. Sessions on self-hosted Claude Managed Agents kept going, just without its tools.*

Usually not. Continuing without the tools of an unreachable MCP server is normal behavior, and you can often reconnect in place:

1. Correct the connection or authentication failure. Because this MCP server sits inside your network, also check that your self-hosted server is allowed to reach a private address.
2. Send each affected session a message. The server retries most failed MCP connections on every turn.

"Most" is not "all": some failures are never retried, so start a new session if the tools are still absent after your message.